**House style guide: writing about Claude Mythos 5 in internal wikis**

These rules keep descriptions of Anthropic's Claude Mythos 5 accurate.

**Quote the tagline with its condition.** Anthropic calls the model the "most capable model for cybersecurity and biology research". Whenever you use that phrase, put the label "Verification required" next to it, so that nobody assumes open access.

**Describe access as an application.** Write "apply to the Anthropic verification program that covers your use case". Mention the Cyber Verification Program as an example, not as the only program. State plainly that unverified organizations cannot use Claude Mythos 5.

**Avoid "latest".** Claude Mythos 5 was released on June 9, 2026, and Claude Mythos 5.2 is now the current Mythos model. Point readers to Anthropic's Mythos 5 to Mythos 5.2 migration guide. Avoid "deprecated" too, since the status is Active (verification required).

**Keep "no sooner than".** The retirement commitment reads "not sooner than June 9, 2027". Writing "retires on June 9, 2027" turns an earliest possible date into a fixed one.

**Use the right name for thinking.** Claude Mythos 5 has *adaptive thinking*, always on, in which the model determines how much to think. Reserve *extended thinking* for the manual `budget_tokens` mode of earlier Claude models, and do not use the term for this model.

**Scope the effort default.** Developers steer adaptive thinking through the effort parameter. Write "defaults to `high` on the Claude API for Claude Mythos 5", naming both platform and model, because other models have other defaults: Claude Opus 5.6, for instance, starts at `medium`.